A freelance developer following the Claude Academy course on Claude with Google Cloud's Vertex AI has adapted its Python example for a gardening advice site. He wrote a function that asks Claude to reorder search results, but he calls it by hand after every search and has already forgotten it on one page.

The course's example code wires re-ranking, the LLM reordering step that follows retrieval, into the retriever itself. The re-ranker function is passed as a parameter when the course's `Retriever` is created:

```python
retriever = Retriever(bm25_index, vector_index, reranker_fn=reranker_fn)
```

Here `bm25_index` is the keyword index, `vector_index` is the vector index, and `reranker_fn` is his function with the signature `reranker_fn(docs, query_text, k)`. With this in place, the re-ranker function gets called automatically after the initial hybrid search completes, so his separate manual calls can go.